**Q: While setting up an Enterprise Admin API key I saw "Claude Tag" and "Bundles" mentioned. Is that something to do with tagging projects?**

No, project tags are a separate feature with their own scopes. Claude Tag is the name for Claude acting as a teammate inside Slack.

A Claude Tag Bundle describes what Claude can reach there. It is a set of access that has a name, holding things like connectors and repositories, and Claude can use it in a Slack channel or in a workspace. On an Enterprise Admin API key, the Claude Tag API scopes are `read:claude_tag` and `write:claude_tag`, whereas project tags use `read:project_tags` and `write:project_tags`.